**The Zebra BI Plugin for Claude: What It Contains**

Zebra BI is a plugin listed in the Claude marketplace for people who work with business data. It packages two kinds of component. One is a connector, the Zebra BI MCP connector, which connects to mcp.zebrabi.com. The other is a group of skills that put the connector to work on particular tasks.

According to its marketplace listing, the plugin delivers three things: interactive IBCS-style charts and tables of business data, variance explanations, and data stories. IBCS names the style or notation that the visuals follow. A variance is the gap between an actual figure and the figure it is compared with. A data story is a narrative built from a dataset, in which messages are backed by charts.

The listing names six skills:

- chart-from-data
- data-source
- data-story
- excel-visual
- story-artifact
- story-brand

Half of the names contain the word "story" (data-story, story-artifact and story-brand), and these three concern telling a data story, turning it into a page and setting its brand. The remaining three deal with locating a dataset or drawing a chart or table.

A finished data story does not have to stay in the conversation. The listing says it can be exported as a PDF, as a shareable artifact page, or as PowerPoint and Excel files. The PowerPoint and Excel exports are described as carrying live Zebra BI visuals.